**I'm nearly done moving the server certificate we supplied for our Claude Enterprise MCP tunnel to a new CA. What proves it worked, and who retires the old CA?**

A tool call through the tunnel is the test. Run it when each install serves the certificate from the new certificate authority (CA), so wait if any cluster or host is still on the old one.

Retiring the old CA is an Owner's job, and you request it only after the test passes. The Owner opens the tunnel's page from **Organization settings > Tunnels** in claude.ai and, under **Certificates**, revokes the CA whose fingerprint matches the old one you recorded in the first step. If the tool call fails, leave the old CA unrevoked.